Alert investigations in the claude-tag-oncall plugin for @Claude Tag in Slack begin without anyone asking. Claude is told to judge first whether a post is an alert or incident, and to leave ordinary chat alone. For a real alert it dedups against a recent thread, routing re-notifications and twin alerts off the same event to the live thread with a one-line pointer. It notes flapping alerts without chasing them, stands down if humans are already on it, and otherwise runs the first pass. A team can ask for a channel or alert to be left alone.